# Decision guide: which format does the 30-day brief take?

The content-strategy skill in Anthropic's Small Business plugin turns sales data into a 30-day content brief. Its format depends on a stored setting, the `Output preference` in the owner's `## Business context` block. The skill tells Claude to check that setting, following a rule from the plugin's shared style guide (`shared/artifact-style.md`), and never to default to a markdown file.

| Preference | What the skill delivers |
|---|---|
| Visual artifact (the default) | An HTML page in the house style |
| docx | The same content as a DOCX file |
| md | The same content as a markdown file |
| notion | A Notion page created through the connector, at a named destination, never overwriting |
| canva | A Canva Doc created through the Canva connector, as a new design each run, named with the date, with tables turned into lists |
| Best for skill | The visual artifact |

**What does the default page contain?** What to promote comes first. Each pick carries the reason behind it, with its numbers set in tabular-nums, and each push has its channel call.

**What if the preferred tool is missing?** When the preference is Notion or Canva and that tool is not connected, Claude is to fall back to the visual artifact and tell the owner that the missing connection is the reason.

**Why does "Best for skill" resolve to HTML?** The skill describes its output as a decision page rather than prose, and for that reason it selects the visual artifact.